**Q: What's the point of `custom_id` in Claude Message Batches? Feels like busywork, honestly, and I'd like my output printed in a tidy order anyway.**

The ID helps with both matching and ordering. Each result from the Message Batches API carries the `custom_id` of the request that produced it, which links an answer to its input. Anthropic's Python example uses `result.custom_id` as a dict key and then sorts the items, so the output prints in ID order:

```python
results = {}
for result in client.messages.batches.results(batch.id):
    if result.result.type == "succeeded":
        msg = result.result.message
        results[result.custom_id] = next((b.text for b in msg.content if b.type == "text"), "")

for custom_id, classification in sorted(results.items()):
    print(f"{custom_id}: {classification}")
```

With three succeeded requests named `classify-0` through `classify-2`, the lines print in that sequence.